Olga maintains internal tools and has a homemade login script that asks the user to type answers in the terminal. She wants Claude Code to call it whenever Google Cloud credentials expire.

On Google Cloud's Agent Platform (formerly Vertex AI), the `gcpAuthRefresh` setting names the command Claude Code runs to renew GCP credentials, but her script is a poor match. Claude Code displays what the command prints, yet it has no way to pass interactive input to it. The setting works well with browser-based flows, where the CLI shows a URL and the user finishes signing in through the browser:

```json
{
  "gcpAuthRefresh": "gcloud auth application-default login"
}
```

Olga should also tell colleagues to act promptly, because the refresh command times out after three minutes if authentication isn't completed.